Portability is the stated purpose behind one firm rule for Claude Cowork plugins: hardcoded paths are never allowed when a plugin points to its own files. Hooks and MCP configs that refer to something inside the plugin should instead write the path with a variable.

```
${CLAUDE_PLUGIN_ROOT}
```

Using it is required in every such case, according to the best practices of create-cowork-plugin, the plugin-building skill that Anthropic keeps in the cowork-plugin-management plugin of its knowledge-work-plugins GitHub repository.